When new review-cycle files land in People/perf-cycle, Claude Cowork can draft an update to the /manager-review skill and a kickoff note for managers on a recurring basis, for instance every Monday at 9am. The feature behind this is the scheduled task, set up through Scheduled in the sidebar or by asking Claude. One condition applies to local folders: Claude can reach them only while the computer is on, awake and running the Claude desktop app.